A founder's first sales hire had a long list of software companies and needed criteria for judging which were most likely to buy. Travis Bryant, Head of US Mid-Market GTM at Anthropic, faced this question at the start of his account propensity scoring project, which gives each account a score so its account executive can prioritize the territory. Before running anything in Claude Cowork, he defined two scoring rubrics with Claude, each with five dimensions: one for tech accounts and one for industries, his term for all the other accounts. The five dimensions for tech were agent opportunity, internal transformation, AI commitment, white space against existing spend, and industry fit. Once the rubric was set, he pointed Claude Cowork at his 4,000-account list.